**Q: I'm new to this. Our Claude Desktop setup uses "Claude Platform on AWS." Since it says AWS, do conversations stay away from Anthropic?**

No. When Claude Desktop on third-party (3P) uses Claude Platform on AWS as its provider, conversations are sent to Anthropic. Two other providers work the same way: the Claude API, and Claude Models on Google Cloud (Anthropic managed).

The names are easy to confuse with Amazon Bedrock and Google Cloud's Agent Platform, where the cloud provider governs data handling at the endpoint. Check which provider your deployment really uses. Turning off telemetry in managed configuration doesn't alter where conversations go on these three providers.